A platform engineer at a game studio, Tomasz has been emailing colleagues a list of the assistant's bundled abilities that they should leave alone. Few people read it, and he wants the app itself to carry the decision.

Claude Desktop on 3P (third-party deployments) has three tool-related managed-configuration keys, all in the Capabilities category:

- `builtinToolPolicy`, named "Built-in tool policy" in the app
- `disabledBuiltinTools`, named "Disabled built-in tools"
- `toolSearchEnabled`, named "Enable tool search"

For his list, Tomasz looks at `disabledBuiltinTools` first, then at `builtinToolPolicy`. Unless a label in a key's entry says otherwise, he can set it in an MDM (mobile device management) profile or the local configuration file, or return it from a bootstrap server. All three keys also work with the Admin Console.